An elicitation dialog is how a running MCP task (a long job that a Model Context Protocol server runs itself) asks you for input in Claude Code. The dialog isn't visible while `/tasks` is open, so close that view to see it. On Claude Code v2.1.324 or later you can postpone your reply by pressing `Esc` in the dialog, unless you have set Claude to wait for the task's result. To bring the question back, run `/tasks`, open the details of the task, and press `Enter`.